**The `guardrail` block on a Bedrock upstream**

In the Claude apps gateway's `gateway.yaml`, `guardrail` is a block placed on a `provider: bedrock` entry under `upstreams`, the list of places where inference goes. It applies an Amazon Bedrock guardrail to every inference request the gateway sends through that Bedrock upstream. The gateway server needs Claude Code v2.1.281 or later. If there are several `bedrock` upstreams, all of them need the block, because the gateway won't start on a mix.

```yaml
upstreams:
  - provider: bedrock
    region: us-east-1
    auth: {}
    guardrail:
      id: gr-abc123
      version: "1"
```